The HIPAA configuration, once applied to a Claude organization, means its members can't use `/web-setup`, the Claude Code CLI command that connects GitHub for cloud sessions from the terminal. Cloud sessions themselves can still be enabled: an Owner can turn them on after the unified HIPAA configuration is applied. Members of such an organization should ask an Owner whether that unified configuration is applied and whether cloud sessions are on.